**Q: Which settings allow Code Mode alongside the sandbox? Claude Desktop on 3P, and some sessions run on SSH hosts.**

Up to two places need a change, and you need Claude Desktop 19.39161.0 or later.

1. Set `codeModeWithSandboxEnabled` to `true` in the configuration of Claude Desktop on third-party (3P).
2. Check whether Claude Code managed settings on the device or on an SSH host also require the sandbox. Every file or profile that does needs `sandbox.allowCodeMode` set to `true`.

Users can then turn on Code Mode, the experimental Claude Code feature in which Claude writes scripts that call its tools, unless `allowedWorkspaceFolders` or limits on built-in tools keep it off. The scripts aren't sandboxed: if a web page or file misleads Claude, a script has the user's full access and can reach hosts outside `allowedEgressHosts`.